**How is a per-task cost limit checked when tuning Claude API latency on an eval? Piece by piece, or overall? And is it a hard cutoff?**

Overall. A measured latency search, the staged comparison of many latency changes on an eval, applies the cost limit per task to whole configurations, where a configuration is a combination of model, effort and thinking. What gets compared with the limit is that configuration's cost per task.

The cutoff allows for measurement noise: a cost per task that falls within the noise of the limit counts as within the limit. "No more than today's cost" is read the same way, so a configuration that costs more than the current setup by an amount inside the noise still qualifies.